**Question:** I've always saved only Claude's reply string into my Python history list. Does that habit still work once I enable automatic summarization on the Messages API?

**Answer:** Change it. With threshold compaction (beta), the summary arrives as a `compaction` block in `response.content`, and storing only the reply text leaves it out. Append the user message, make the call, then append the whole content list, which includes any `compaction` block automatically:

```python
messages.append({"role": "user", "content": user_message})

response = client.beta.messages.create(
    betas=["compact-2026-01-12"],
    model="claude-opus-5-6",
    max_tokens=16000,
    messages=messages,
    context_management={
        "edits": [
            {
                "type": "compact_20260112",
                "trigger": {"type": "input_tokens", "value": 100000},
            }
        ]
    },
)

messages.append({"role": "assistant", "content": response.content})
```

Those three steps are the entire loop for continuing from the summary alone. Here compaction triggers when input reaches 100,000 tokens.